The Claude.ai instructions of the skill-creator skill (anthropics/claude-plugins-official) cover reviewing test results when Claude can't open a browser, for example because Claude.ai's VM has no display or Claude is on a remote server. In that case Claude skips the browser reviewer entirely and shows each test case's prompt and output directly in the conversation. If an output is a file the user needs to see, such as a .docx or .xlsx, Claude saves it to the filesystem and says where it is so the user can download and inspect it. Feedback is requested inline.